A freelance copy editor named Tomás wrote his house-style rules as plain paragraphs, saved them as `SKILL.md`, and asked a colleague whether that was enough to package them for an AI agent. The colleague noticed that the file opened straight into prose, with nothing above it.

Under the Agent Skills format, a `SKILL.md` file must have two parts in a fixed order. YAML frontmatter comes first: a block of `key: value` fields set between `---` lines. Markdown content follows it. Tomás had the second part only, so he added the first:

```markdown
---
name: house-style
description: Applies the house style guide to articles. Use when editing or proofreading copy.
---

Spell out numbers below ten.
```

His original paragraphs stay as they were, now placed below the closing `---` as the Markdown content.